**My notes from mid-May 2026 say Claude Platform on AWS lacked webhooks for agents, so I planned to poll instead. Still accurate?**

Those notes went out of date on May 29, 2026. That release made three Claude Managed Agents features available on Claude Platform on AWS: webhooks, multiagent orchestration, and self-hosted sandboxes. Self-hosted sandboxes are the alternative to running an agent's tool execution in Anthropic's infrastructure.

Since Claude Platform on AWS authenticates through IAM, the release had a permissions side as well. It came with new IAM actions and a managed policy named `AnthropicSelfHostedEnvironmentAccess`. Review those actions against your existing IAM setup before switching your design from polling to webhooks.